**`pincode_updated` event handler**

`pincode_updated` is the event whose handler the Zoom plugin's customer support co-browsing guide points to when a customer can't see the PIN in a Zoom Cobrowse session. The PIN is the code that is generated and displayed to the customer, who shares it so that the support agent can enter it and view the customer's page. The guide's solution for a missing PIN is to check that the `pincode_updated` event handler is properly attached.